Local work on members' computers survives one particular HIPAA change on Claude Enterprise, although the removal of inactive local Cowork tasks carries on as before. That ongoing cleanup can permanently delete Cowork (local mode) tasks after 30 inactive days or after an administrator-set period. The change in question is the move from the earlier (local mode) configuration, which was for local Claude Code and Cowork sessions, to the unified HIPAA configuration.